Stale invitations tie up capacity when a Claude Enterprise plan draws members from a finite pool of purchased seats. An invitee who has not yet responded is holding a seat, which the platform chose from the lowest tier that had room, since callers cannot name a seat or tier when creating an invite through the Admin API. Withdrawing that `pending` invite frees the seat, as does letting it expire. Once the person has joined, removing the member is what gives it back.